**Q: We want to ship private plugins to everyone in our claude.ai organization. Do I have to give all our members access to the source repos?**

No. Put the plugin folders inside the marketplace repository, the repo with `.claude-plugin/marketplace.json` that you sync through **Organization settings**, and reference each one with a relative path starting with `./`, such as `./plugins/deploy-tools`.

Organization sync packages each plugin as it distributes it, so members never need access to a separate source repository. They don't need access to the marketplace repository either, and their Git credentials aren't used. On a Team or Enterprise plan, a marketplace repository on github.com or gitlab.com must be private or internal, so plugin folders committed there aren't public.